Claude for Android limits its data access to what each request needs. It uses current location only when that is relevant, and the location tool is currently unavailable to members of Team or Enterprise plans. It uses calendar event details to check availability and to create or modify events. Health Connect data (beta; Pro, Max, and Ultra plans; Android 14 or later; US only) is read only when a question requires it and permission has been granted. Alarms and timers are created directly through the device's standard functions, without accessing personal data.